Once a shift ends, the manager of a dog-walking marketplace wants a printout of what the route-planning agent did. The developer's workaround keeps a live connection open all day just to copy activity into a text file.

A Claude Managed Agents session's events can be fetched on demand instead of streamed. In the TypeScript SDK (`@anthropic-ai/sdk`), `client.beta.sessions.events.list` takes the session ID and returns an object whose `data` field holds the events:

```typescript
const events = await client.beta.sessions.events.list(session.id);
for (const event of events.data) {
  console.log(`${event.type}: ${event.id}`);
}
```

The loop iterates over `events.data`, not over `events` itself. Each printed line shows the event's type, such as `agent.message` or `agent.custom_tool_use`, followed by its ID. This polling call suits a report that runs when the manager asks for it.